**Notes, threads and conversation items in the Allo plugin: a comparison**

The Allo plugin for Claude, listed on the Claude marketplace, lets people exchange SMS messages, retrieve call recordings and transcripts, and work with the contacts and deals in their CRM (customer relationship management system) from within Claude. Several of the tools on its listing refer to notes, threads and conversation items. The listing supplies names only, so the comparison below goes by those names.

| Object in the name | Tools on the listing | Verbs used |
|---|---|---|
| Contact note | `allo_create_contact_note`, `allo_delete_contact_note` | create, delete |
| Conversation note | `allo_create_conversation_note`, `allo_get_conversation_note`, `allo_delete_conversation_note` | create, get, delete |
| Thread | `allo_create_thread`, `allo_find_thread`, `allo_add_thread_comment` | create, find, add |
| Conversation item | `allo_get_conversation_item`, `allo_batch_get_conversation_items` | get, batch get |

Notes come in two kinds. Contact notes and conversation notes each have a create tool and a delete tool, and conversation notes also have `allo_get_conversation_note`.

Threads follow a different pattern. Their lookup tool uses the verb "find" instead of "get", and a third tool, `allo_add_thread_comment`, names a thread comment as the thing being added.

Conversation items differ again: both of their tools are named with "get". One is singular, `allo_get_conversation_item`, and the other is the plural batch form, `allo_batch_get_conversation_items`.